Tracking open tasks, recalling a specific project detail and asking Claude about a recent discussion are uses that one Claude marketplace listing claims for its meeting-history plugin. The same listing says the summaries, key decisions and action items from team syncs can be reached directly within the user's workflow. The plugin described this way is Spinach AI, which connects Claude to a user's Spinach AI meeting history.